**One command for standard single-cell QC**

To run standard quality control on an AnnData file or a 10X Genomics `.h5` file, six packages must be available: anndata, scanpy, scipy, matplotlib, seaborn and numpy. The same script handles both files because it recognizes the format on its own.

```bash
python3 scripts/qc_analysis.py input.h5ad
python3 scripts/qc_analysis.py raw_feature_bc_matrix.h5
```

These commands start the complete pipeline of the single-cell-rna-qc skill, found in the Bio-Research plugin of Anthropic's anthropics/knowledge-work-plugins repository.